# SEP-2577 and the slimming of the MCP core

The Model Context Protocol (MCP) proposal SEP-2577, titled "Deprecate Roots, Sampling, and Logging", was created on 2026-04-14 by Kurtis Van Gent. It is a Standards Track proposal and has reached Final status. Its text is kept as a historical record of the design as it was accepted, which means that protocol changes made afterward do not appear in it. For authoritative requirements, an implementer reads the current MCP specification and its changelog.

Three core features are deprecated by the proposal. Roots tells a server which directories or files it should operate on. Sampling lets a server ask the client for an LLM completion. Logging carries structured log messages from a server to a client.

The reasoning starts from a goal: the MCP specification aims to remain minimal and focused. A feature becomes a candidate for removal when few implementations adopt it, when existing alternatives overlap with it, or when its implementation burden is out of proportion to its value. Leaving such a feature in the core adds work for every client and server, slows the evolution of the protocol and makes the specification harder to learn. SEP-2577 judged that all three features met these criteria.

Deprecation begins with the specification version that includes the SEP, which the proposal expected in June 2026. Every specification version released within one year of that version's release keeps the three features fully functional.

Nothing changes on the wire during the deprecation period. No types are removed, capability negotiation stays as it was, and existing implementations keep working. The deprecation acts as a signal to the ecosystem to stop building on Roots, Sampling and Logging and to plan for their eventual removal.